**Tracing every claim in a draft to evidence**

Suppose a draft investor update has ten claims and four source files. The Claude Cookbook handles this with a Claude Code dynamic workflow launched from the Python Agent SDK. A first agent extracts the claims. Each claim then gets its own verifier, and the verifiers run in parallel with clean contexts and a fresh reading of the files. Skeptic agents next challenge the verdicts, and one last agent assembles a go/no-go report that becomes the workflow's result. Spreading the items across agents and then attacking their conclusions is called the fan-out plus adversarial verification pattern.